**Two checks before committing to a model on Google Cloud**

Picking a model for a deployment on Claude Models on Google Cloud (Google managed) raises two questions. First, does the intended region offer it? Regions carry different Claude models, and a search for "Claude" in Model Garden shows the lineup. Second, when does it retire? The Claude API schedule may not match, since Google sets the lifecycle dates here. Google Cloud's "Anthropic Claude models on Agent Platform" page gives the current retirement date and covers regional availability as well.